Priya is starting a small internal app for her company's Zoom Team Chat and wants one settings file listing every configuration value before she writes any code. The team-chat skill of the partner-built Zoom plugin, in Anthropic's knowledge-work-plugins repository, lists six standard `.env` keys for a Zoom Team Chat app:

```
ZOOM_CLIENT_ID=
ZOOM_CLIENT_SECRET=
ZOOM_REDIRECT_URI=
ZOOM_BOT_JID=
ZOOM_SECRET_TOKEN=
ZOOM_VERIFICATION_TOKEN=
```

Not all six apply to every app. The client ID and client secret are required. The redirect URI is needed for the OAuth code flow, and the bot JID is needed for chatbot flows. The secret token is recommended, while the verification token is legacy only. Priya can start from this list and fill in the keys that match her app.